**Q: Surely everything on the Anthropic client supports `.asResponse()`? I'd like the headers from the beta tool runner in TypeScript.**

Most methods do, but not this one. In the Anthropic TypeScript SDK, `.asResponse()` belongs to `APIPromise`, the promise type returned by methods such as `client.messages.create()`. The `client.beta.messages.toolRunner()` helper, found under the `beta` namespace, doesn't return an `APIPromise`, so you can't call `.asResponse()` on it.

To read response headers for `client.beta.messages.toolRunner()`, use SDK middleware.

Don't carry over the fix for the streaming helper by analogy. `client.messages.stream()` also returns no `APIPromise`, and its headers are read by calling `.withResponse()` on the stream. For the tool runner, middleware is the route.